A platform administrator is asked to provision secrets for a new Zoom service written in Node.js. The developers sent a vague request, and he wants to know exactly which values each part needs.

The Rivet SDK runbook in the partner-built Zoom plugin (Anthropic's `anthropics/knowledge-work-plugins` repository) lists the credentials for `@zoom/rivet`, and they depend on how each module authenticates and whether it receives events.

Every module's auth flow needs a `clientId` and a `clientSecret`. Webhook verification uses `webhooksSecretToken`, which is required for receiver flows, the ones in which the app receives events. S2S (server-to-server) modules also need an `accountId`. User OAuth modules need both a `redirectUri` and a `stateStore`.

An S2S module that receives events would therefore need `clientId`, `clientSecret`, `accountId` and `webhooksSecretToken`.